At a community radio station, producers chat with an agent that assembles playlists. When the schedule changes, the backend slips in a line such as "NOTE FROM SYSTEM: the evening slot is now 45 minutes" disguised as something a producer typed. Claude Managed Agents (beta) has a dedicated event for that purpose. An application sends a `system.message` event to a session to append system-level context.

That gives the station's developer two kinds of outgoing events with different roles. The `user.*` events, such as `user.message`, start a session and steer it as it progresses, so they carry the producers' requests. The `system.message` event carries background from the application itself, such as the shortened slot. Both travel in the same direction, from the application to the agent.